A newly hired associate in a hospital group's legal department receives a polished memo produced with an AI tool and wonders whether she can forward it as the department's answer. If it came from the `litigation-legal` plugin in Anthropic's anthropics/claude-for-legal repository, it is not finished yet. The plugin's README states: "Every output is a draft for attorney review — cited, flagged, and gated — not a legal conclusion."

The README divides the labor explicitly. The plugin reads the documents, applies the user's playbook, finds the issues and drafts the memo. A lawyer then reviews, verifies and decides. For the associate, the memo represents the plugin's half of the job. Her half, or her supervising attorney's, is to review the draft, verify what it says and make the decision before the department treats it as its position.